How does a developer control the response format when the model will not take a prefilled `Assistant` turn? The question arises on Claude Mythos Preview and on Claude 4.6 and later models, where prefilling (starting Claude's reply for it) is unsupported. One answer is to describe the format in system prompt instructions. The other, on models that support it, is structured outputs, the Claude API feature meant for schema-following JSON.